**A fourth line in a transparency log checkpoint is not an error**

A parser that insists on exactly three body lines can reject a valid checkpoint from the beta Access Transparency transparency log of the Compliance API. Three lines have a set meaning: line one is the origin (for example `axt.anthropic.com/25f6429a-3293-49bf-afed-cb312911554b`), line two is a decimal tree size (for example `1207`), and line three is the base64 root hash. Whatever follows them and is unfamiliar should be ignored when parsing, but kept for the signature check, because it is signed content. Together these lines form the checkpoint body.